`doc-quote` is a block in the html-plan skill, part of the html-plan plugin in the GitHub repository anthropics/claude-plugins-community. The plugin turns a plan into one HTML page, and this block shows who asked for the change, in that person's own words. It carries attributes such as `via`, `from`, `at` and `href`. The skill's blocks reference gives two rules for the text inside it: "Quote, do not paraphrase" and trim with `…`.

```html
<doc-quote via="github" from="dana" at="2026-03-02" href="https://…">…</doc-quote>
```